A hiring coordinator at a logistics firm opens her inbox on Monday to a pile of applications for a single warehouse supervisor role. She wants to know whether anyone has spoken publicly about building software for reading resumes in bulk, and where she could hear it from the builders themselves.

One place to look is the Code with Claude session titled "How Metaview built self-improving prompts for application review." It presents Metaview, a company that describes its work this way: "At Metaview, we help recruiters sift through thousands of resumes a day." That volume is Metaview's own claim, and it matches her problem, since application review means going through candidates' submissions. The session's page on claude.com offers a "Watch recording" option, so she can open it and hear Metaview's account directly.